The `planning-goals` skill, used by the shopping agent in Anthropic's anthropics/commerce-agents repository, sets its aim as a plan the customer can take in at a glance, change one piece of, and act on when they choose. It gives Claude an order of work: settle the steps first, then attach the items to them. Four parts organize its instructions, titled Frame it, Fill it, Show it and Change it.